Claude for Teachers is an educator-only offering. It is not for students, and it has no student accounts. Two groups fall under Anthropic's Consumer Terms of Service instead of the K-12 terms: students over 18, and educators who use Claude outside their work as educators. Where a district has set up a Claude for Teachers organization, use of Claude inside that organization is governed by the K-12 terms that the district accepted.